Some genome alignments in a research assistant finish in a minute, and others take half an hour. Claude launches them from code it writes, and the developer needs to know what to send back through the Messages API in each case.

This is programmatic tool calling, where the code waits about 4 minutes for a tool result. Such a call can't be async, so a result with `status: "running"` returns the 400 error ``a `tool_result` for a call made by a program``. Each call gets one final result instead.

For an alignment that ends within the waiting time, the developer sends that final result when the work is done. For a longer one, the final result goes out within the roughly 4 minutes and says that the work continues. Claude can then get the output from a later tool call, for example to a `check_alignment_status` tool that reports the job's status.